**Responding to a plan in Claude Science**

A plan that Claude shows in Claude Science, before long work or when a choice is yours, can be answered in three ways. Approving it lets Claude start. Telling Claude what to change asks it to adjust the plan. Editing the plan yourself puts the changes in your own hands. Claude Science brings plugins and interactive viewers to Claude, and in its chats Claude writes and runs code to analyze your data.